Fitting classes, deadlines, gym sessions, shifts and plans with friends into one week is a task that can be done inside a conversation with Claude. The plugin built for it is Goony. It appeared in the Claude Marketplace's "Trending now" list, which the marketplace captions "Fast-growing plugins this week," separate from the "Most popular" list of ten plugins.